**Q: I've been putting `if work.data.type != "session"` in front of every `handle_item` call in our Python self-hosted Managed Agents code. Necessary, or am I being paranoid?**

In front of `handle_item`, it's redundant. That method, which services one already-claimed work item, performs the check internally and skips anything that isn't a session.

The guard matters in a different place: an orchestrator that takes items from the work poller and dispatches containers on its own. There, your code decides what gets a container, so it has to skip non-session items:

```python
async for work in client.beta.environments.work.poller(
    environment_id=environment_id,
    environment_key=environment_key,
    auto_stop=False,
):
    if work.data.type != "session":
        continue
    start_container(work)  # your own function
```